A translation bureau's agent produces a long glossary for each client, and the developer has been asking it to print the entire thing in its reply so she can copy it out.

Claude Managed Agents (beta) offers a cleaner handoff. Files the agent writes to `/mnt/session/outputs/` in its sandbox become available through the Files API, scoped to the session, where they can be listed and downloaded. She tells the agent to save the glossary there, then fetches it with the Python SDK. Filtering by `scope_id`, the session's ID, requires the `managed-agents-2026-04-01` beta header:

```python
files = client.beta.files.list(
    scope_id="sesn_abc123",
    betas=["managed-agents-2026-04-01"],
)
for file in files:
    print(file.id, file.filename)

content = client.files.download(files.data[0].id)
content.write_to_file("output.txt")
```

An output can appear a few seconds after the session goes idle, so she lists again after a short delay if it is missing. Once listed, its upload is complete.